**Q: When did Anthropic add OpenTelemetry export, and is it generally available yet?**

Anthropic announced OpenTelemetry export on October 14, 2026, and it was announced as a beta feature. The export sends spans, the individual records that make up a trace, to a customer's own tools. Two kinds of activity are covered: requests to the Messages API and sessions in Claude Managed Agents. The changelog entry, titled "Trace API requests and agent sessions with OpenTelemetry", lists the feature under the API account type and the Engineering department.